**Q: Am I right that a listing, rather than a table, is acceptable for adverse events that made participants stop treatment early? I'm following the FDA protocol template in the clinical-trial-protocol skill from anthropics/healthcare.**

A: You are. Under Section 9.4.4, Safety Analyses, adverse events (AEs) leading to premature discontinuation from the study intervention should be presented "either in a table or a listing." The same choice applies to serious treatment-emergent AEs. One further check belongs to this part of the protocol: what you write in 9.4.4 should be consistent with the information in Section 8.2, Safety and Other Assessments.